**Session budgets in Claude Managed Agents**

A budget on a Claude Managed Agents session is an enforced cap on list cost. The July 2026 Claude Cookbook recipe "Budgets: cap what a session can spend" follows it through three identifiers:

- `session.usage` events show spend accumulating.
- `budget_reached` marks the pause when the session hits its cap.
- `sessions.update` raises, lowers or removes the cap.

The recipe is listed under Claude Managed Agents and Observability.